# Worked Example: Debugging a Host Screen on iOS

A developer is building a React Native screen from which a host starts a meeting with the Zoom Meeting SDK. Testing on an iPhone goes badly, so she follows the "Common Issues" troubleshooting guide from the Zoom plugin in Anthropic's knowledge-work-plugins repository.

**Component structure.** Her host screen calls the `useZoom()` hook, and she finds that it renders outside `ZoomSDKProvider`. The guide lists this under provider/hook misuse: components that call `useZoom()` must be wrapped in `ZoomSDKProvider`. She moves the screen inside the provider.

**iOS initialization.** Her init settings, copied from another project, set `bundleResPath`, `appGroupId` and `replaykitBundleIdentifier`. For iOS-specific init issues, the guide treats these three as optional fields to include only when needed and to configure correctly. She removes the ones her app does not need and reviews the configuration of whatever stays.

**The `startMeeting` call.** Starting the meeting still fails. The guide gives two checks for this case, both centered on `zoomAccessToken`, also called the ZAK. The first is that the token is present and unexpired, and hers passes. The second is that the host account and the meeting's ownership match the ZAK context. Here she finds a mismatch: the meeting belongs to a colleague's account, while her ZAK is for her own test account. She switches to a meeting owned by the host account that matches her ZAK, which satisfies the second check.